# Review comments on a launch checklist for Continue with Claude

A developer drafted the checklist below for sign-up from your connector, the Sign in with Claude beta feature that offers **Continue with Claude** in a dialog box when someone adds a connector in Claude. "The app" means the OAuth app that the live server uses. As a Beta Service, the feature is prerelease software whose behavior can change.

> 1. Test the connector on its claude.ai test page.
> 2. Submit the connector for review in the Claude Console.
> 3. Finish the remaining edits to the app while the request is open.

**Comment on step 2.** This step assumes that every Console organization can submit connectors, which isn't so. An organization with a data setting such as zero data retention, HIPAA readiness, or a customer-managed encryption key has no way to submit connectors in the Console. Add a check of the organization's settings ahead of this step, and give it a second branch: when such a setting is present, contact Anthropic support instead.

**Comment on step 3.** The order is risky. An app change that starts a review of the app cancels a connector review request that is still open, and the request then has to be made again once the app's review has ended. Move the app edits earlier.

The revised checklist:

> 1. Finish the edits to the app. If one starts an app review, note when that review ends.
> 2. Test the connector on its claude.ai test page.
> 3. Check the Console organization for a data setting such as zero data retention, HIPAA readiness, or a customer-managed encryption key.
> 4. With such a setting, contact Anthropic support. Without one, submit in the Console.
> 5. Hold further app changes that could start a review while the request is open.